`claude-haiku-4-5-20251001` is a full ID, meaning a model identifier that ends in a date, and it refers to Claude Haiku 4.5. No other current Claude model has a full ID listed. Claude Haiku 4.5 also has an alias, a shorter identifier with no date, and that alias is the recommended one to use: `claude-haiku-4-5`. This Python SDK call looks the model up by alias through the Models API:

```python
m = client.models.retrieve("claude-haiku-4-5")
```